**The code map template in the Playground plugin**

The Playground plugin, published in Anthropic's claude-plugins-official repository on GitHub, supplies a playground skill for building playgrounds: self-contained HTML files in which a user adjusts controls, watches a live preview and copies out a generated prompt for Claude. One of the skill's templates, `code-map.md`, covers playgrounds that visualize codebase architecture. It applies to component relationships, data flow, layer diagrams and system architecture, with interactive commenting so that the user can give feedback.

A code map draws its architecture diagram on an SVG canvas. The user clicks a component to attach a comment, and each comment becomes part of the generated prompt. Filters for layers and for connections let the user narrow the view to a particular part of the system.

The screen is divided into a controls panel and a canvas beside it. The panel holds view presets, layer toggles, connection type filters and a list of the user's comments, each with a delete button. The canvas shows nodes and connections, carries zoom controls and places a legend at the bottom left. Below the canvas sits the prompt output with a Copy Prompt button.

Each decision the user makes has its own control. Preset buttons choose the system view, with examples such as Full System, Chat Flow, Data Flow and Agent System. Checkboxes set which layers are visible, for example Client, Server, SDK, Data and External. Connection types get checkboxes with color indicators. Feedback on a component goes through a click-to-comment modal containing a textarea, and +/−/reset buttons scale the SVG for detail.